`GET /v1/organizations/telemetry_destinations` is the list operation in the Claude API's beta Telemetry Destinations endpoints. It returns the OpenTelemetry destinations registered for the organization, ordered newest first. The call can optionally be narrowed so that it returns only the destinations that cover given workspaces.

```
GET /v1/organizations/telemetry_destinations
```